# Troubleshooting the Managed Agents thread stream on Amazon Bedrock

These entries concern `GET /anthropic/v1/sessions/{session_id}/threads/{thread_id}/stream`, part of the Claude API's Managed Agents beta on Amazon Bedrock. A "preview" here means the `event_start` and `event_delta` deltas that a connection receives ahead of an event when it sets the optional `event_deltas[]` query parameter.

**A preview began and its final event never came.** Check whether the model request ended early. After an error or an interrupt, no final event is produced for that request. The preview is closed by the request's terminal `span.model_request_end` event, so the client should treat that event as the end of any preview still open.

**Text assembled from deltas is incomplete.** Delivery of deltas is best-effort. When the final event is produced, it holds the complete content, and the client should replace its assembled text with that content.

**`agent.thinking` was requested, but no thinking text streams in.** That is the expected behavior. This preview consists only of a start, signalling that extended thinking has begun. Wait for the `agent.thinking` event, which concludes it. The value that streams fragments is `agent.message`.

**Results of some built-in tool calls are missing from the log.** Look at which event types the handler matches. A built-in tool's result is reported under either of two types, `user.tool_result` or `agent.tool_result`, and a filter on just one can drop results. Match both names.